**FAQ: naming and describing eval variants**

These answers apply to evals built with `/claude-api build-eval` and to the report builder of the claude-api skill. A variant is one version of the app's harness, stored in its own directory and compared against the baseline.

*Can I call a directory `v1-better-prompt` so that teammates know what it is?*
No. Only `baseline` and `v<N>` (`v1`, `v2`, and so on) are recognized. The builder ignores `v1-better-prompt`, `variant_a` and any other name, and it gives no warning when it does.

*Then where does the human-readable name go?*
It goes in `change.md`. Every non-baseline variant should have this file, which explains what changed and why. Its first line that is not a heading becomes the variant's one-line description.

*What do I lose by skipping `change.md`?*
The report's Harness Changes panel has no rationale. A reader can see that a metric moved and cannot see what caused the movement.

*Is `summary.json` required?*
It is optional. Its shape is:

```
{"description", "label", "target": "system_prompt"|"skill"|"tools"|"code", "suspicious"}
```

When the file is absent, the report uses the first line of `change.md` instead.

*Will the builder stop me if I forget these files?*
It will not. Omitting the non-baseline files (`change.md`, `change.patch` and the before/after snapshot pairs) raises no error. The report still builds, and its Harness Changes panel is quietly empty, so open that panel and look before sharing the result.